A design agency keeps one workspace per client project in its Claude Console organization. When an engineer joins a project, the agency's staffing tool should grant access to that project and then show everyone who has it.

The Claude Admin API manages user access to specific workspaces. In Python, `client.organization.workspaces.members.add` takes the workspace ID first, then `user_id` and `workspace_role`, for example `workspace_developer`. `client.organization.workspaces.members.list` also takes the workspace ID first, and each member it returns has `user_id` and `workspace_role`. For adding members in a Claude Console organization, set an access token in `ANTHROPIC_AUTH_TOKEN` and unset `ANTHROPIC_API_KEY`.

```python
import anthropic

client = anthropic.Anthropic()

client.organization.workspaces.members.add(
    "wrkspc_01JwQvzr7rXLA5AGx3HKfFUJ",
    user_id="user_01WxYzAbCdEfGhJkMnPqRsTu",
    workspace_role="workspace_developer",
)

members = client.organization.workspaces.members.list(
    "wrkspc_01JwQvzr7rXLA5AGx3HKfFUJ", limit=10
)
for member in members:
    print(f"{member.user_id}: {member.workspace_role}")
```